Hana models ocean currents, and her datasets sit on the institute's cluster, far too large for her laptop. She has been asking Claude for scripts, copying them over, and pasting results back. Her organization has zero data retention for Claude Code, so she uses Claude Science (beta), Claude's scientific research tools, through Cowork in the Claude desktop app.

Claude Science can use a server or cluster from Cowork through **Remote compute**, which connects to the machine over SSH. Hana does the following:

1. In the desktop app, she goes to **Science** in the sidebar.
2. Under **Remote compute**, she selects **Add compute**.
3. She picks a machine, or adds one, to connect over SSH.
4. She selects **Start new task**, then sends the message.

The same steps apply in organizations that keep **Chat and Cowork unified** off and use Claude Science in Cowork only.